The `gaps` skill in Anthropic's regulatory-legal plugin (Regulatory Counsel, in the claude-for-legal repository) is intended for requests such as "what gaps are open", "gap tracker" or "remediation status". It also covers cases where a user wants to close a tracked gap or risk-accept one. The skill takes one optional argument, either `--close GAP-ID` or `--accept GAP-ID`, where `GAP-ID` stands for the tracked gap's identifier. Its argument hint reads:

```
argument-hint: "[optional: --close GAP-ID | --accept GAP-ID]"
```